**Q: The UIs I get look bland, so I've concluded Claude just isn't good at visual design. Am I wrong?**

The Claude Cookbook guide "Prompting for frontend aesthetics" (October 21, 2025), whose Python notebook uses `claude-sonnet-5-5`, reaches a different conclusion: Claude has strong design capabilities but defaults to safe, generic choices. It names three prompting techniques that reliably produce more distinctive output:

1. **Target specific design dimensions.** Direct attention to typography, color, motion and backgrounds individually.
2. **Reference concrete inspirations.** Suggest IDE themes or cultural aesthetics without being overly prescriptive.
3. **Explicitly avoid common defaults.** Name them, for example Inter, Roboto, Arial, and purple gradients on white backgrounds.

The guide's full aesthetics prompt applies all three and works well as a baseline. Isolated prompts, which cover one aspect or one theme, give more control.